**Questions from a team moving from the Messages API to Managed Agents**

*Our Messages API calls set `thinking.type` to switch thinking off. Where does that go on an agent?*

It has no place there. Thinking, the reasoning that Claude does before answering, is always on in Managed Agents. Turning it off exists only on the Messages API, where `thinking.type` is set to whichever value the chosen model accepts.

*Then how do we make an agent respond faster?*

Lower the effort on the agent's model. Effort is the setting to reduce when responses should be faster or cheaper, and it is the substitute that Managed Agents offers for turning thinking off.

*Is that a worse option than what we had?*

For speed and cost, lower effort is the recommended choice on the Messages API too. At low effort Claude can still think about the occasional difficult request. With thinking off, the answer comes with no reasoning first, however hard the request is.

*What were we gaining and losing with thinking off?*

The gain was time and tokens on short, routine tasks. The loss was quality on tasks that take several steps. Many models also don't permit thinking to be turned off at all, and reducing effort is the better thing to try first.

*One of our Messages API services turned thinking off only so that users wouldn't see the reasoning text. Should it keep doing that?*

No. When hiding the thinking text is the only goal, leave thinking on and set the `display` field of the thinking configuration to `"omitted"`.